QA engineer Noah thinks the `CLAUDE.md` in his `tests/` subdirectory might be too long for Claude Code, because the final instructions get ignored. His editor shows a line count, but the limit for files that load on demand is measured in characters.

In Bash or Zsh, this command prints the character count:

```bash
wc -m path/to/CLAUDE.md
```

He compares the number with his session's limit, which is 40,000 characters with a 200K context window. If the file is over, he can trim it or move part of it into one or more rules files, each of which counts against the limit on its own. If it is under, size isn't the cause, and he should check for others, such as vague or conflicting instructions. Before v2.1.309, on-demand files had no such limit applied.